Stand-up was starting in two minutes, and Benedikt, a mobile developer, had spent the whole morning in one Claude Code session. He needed a single sentence on what the session had covered and had no time to scroll back through it.

The Claude Code command `/recap` produces that sentence. It generates a one-line summary of the current session whenever you ask:

```
/recap
```

Benedikt had seen a similar summary before without typing anything. That was the automatic session recap, which Claude Code shows after you've been away. Since he had been at his desk all morning, the on-demand form was the one that suited him: `/recap` gives the one-line summary at the moment he chooses, with no absence needed to trigger it.